**My route handlers are filling up with thread logic for Claude. How do I structure it so callers needn't care whether a thread exists?**

Put it behind one function. For message threads on the Messages API (beta `message-threads-2026-08-12`) without the SDK's thread helper, a single Python `send` can own all four paths: creating the thread, continuing it, replaying the full history into a new thread, and falling back to requests without `thread`. The history and the last response id live alongside it, so callers pass only the new turn and get a `BetaMessage` back. Both types come from `anthropic.types.beta`:

```python
from anthropic.types.beta import BetaMessage, BetaMessageParam

def send(new_messages: list[BetaMessageParam]) -> BetaMessage:
    ...  # create, continue, replay or fall back

reply = send([{"role": "user", "content": "How long does standard shipping take?"}])
```